Priya maintains an internal writing assistant and keeps a hand-typed text file of Claude model names that she updates whenever she happens to hear about a release. Twice now the file has been out of date. The Claude API can answer the question itself: the beta List Models endpoint, `GET /v1/models`, returns the available models, so her application can determine which ones it can use in the API instead of trusting the text file.

```bash
curl https://api.anthropic.com/v1/models \
    -H 'anthropic-version: 2026-10-21' \
    -H "Authorization: Bearer $ANTHROPIC_API_KEY"
```

Models released more recently come first in the response. If Priya fills her dropdown in the order returned, the newest releases sit at the top without any sorting code of her own.